A staff engineer at an insurance software company keeps explaining the same internal quirks to a general-purpose assistant. He wonders whether other teams have built something that already knows their particular systems and business rules.

According to Anthropic's guide "Scaling agentic coding across your organization," reflecting insights as of August 2025, they were doing so. Teams were building specialized agents on top of agentic coding platforms like the Claude Code SDK. The result was a domain-specific AI assistant, meaning one focused on a single area of work, that understands the team's unique technical challenges and business requirements.

The pattern has two layers. The platform, such as the Claude Code SDK, sits underneath, and the team builds its own purpose-specific agent on top. For the engineer, that means choosing one area of his company's work and building an agent around it. The guide's examples include on-call automation, migration, and documentation.